**Q: I'm reviewing how the Kiteworks MCP Server handles authorization. My understanding is that it's OAuth with PKCE. Is that correct, and which version and flow?**

That is correct. The Kiteworks MCP Server, the Claude marketplace plugin that connects AI assistants to a Kiteworks instance over the Model Context Protocol (MCP), uses OAuth 2.1. The specific flow is the Authorization Code flow with PKCE. Its listing includes this among the key features, worded as "OAuth 2.1 Security: Authorization Code flow with PKCE," next to file management, folder operations, search, and user information.